A potter who sells mugs on Etsy has watched three similar shops grow over the past year. She wants a way to keep an eye on them from inside Claude, rather than opening each shop page by hand every week.

Competitor Shop Tracker for Etsy, a plugin in the Claude marketplace, is built for tracking competitor shops on Etsy. According to its listing, it lets a seller do four things: save shops to follow, see those shops' public sales, reviews and listing counts, look at their most viewed listings, and find tags that the seller's own listing does not use yet.

For the potter, that means she can save the three shops, check their public numbers, see which of their listings draw the most views, and learn which tags her mug listing is missing. She adds the plugin with the Add to Claude button on its marketplace page.